**`created_at` and `resolved_at` on a requester entry**

`created_at` and `resolved_at` are the two timestamps on each entry from List Connector Request Requesters, the Claude API endpoint that lists members' requests for one directory connector. `created_at` records when the member asked. `resolved_at` records when the request was decided and is null while the status is `pending`. Both are RFC 3339 datetime strings:

```json
"created_at": "2019-12-27T18:11:19.117Z",
"resolved_at": "2019-12-27T18:11:19.117Z"
```

The endpoint is in beta, requires the header `anthropic-beta: ce-connectors-2026-09-16`, and is available only to Claude Enterprise organizations without HIPAA readiness enabled.